Spinach AI is a plugin listed in the Claude marketplace on claude.com. Its job is to connect Claude to a user's Spinach AI meeting history, so that what was discussed in past meetings becomes available while working with Claude. The listing's tagline describes Spinach AI as "the system of action for conversation data," and the page offers an "Add to Claude" button.